A news briefing app plans three subscription tiers, each on a different Claude family. Every tier must be able to pull several feeds in one reply, and the developer is about to build a separate one-lookup path in case some family can't.

That path isn't needed for supported models. Parallel tool use, in which Claude may call multiple tools in a single Claude API response, is supported in all three families:

- Opus: `claude-opus-5-6`, `claude-opus-5-5`, `claude-opus-5`, `claude-opus-4-8`, `claude-opus-4-7`, `claude-opus-4-6` and `claude-opus-4-5-20251101`
- Sonnet: `claude-sonnet-5-6`, `claude-sonnet-5-5`, `claude-sonnet-5` and `claude-sonnet-4-6`
- Haiku: `claude-haiku-5-5` and `claude-haiku-4-5-20251001`

Whichever of these a tier uses, the app handles several `tool_use` blocks per response and returns all `tool_result` blocks in one user message.